**Q: For Claude token counting on Google Cloud (Google managed), the URL has a `models/` segment. I assumed `claude-opus-5-5` goes right after it. Correct?**

That slot is already taken. In the Google managed request to Claude's Token Count API (beta Messages API), which counts a Message's tokens without creating it, the text after `publishers/anthropic/models/` is `count-tokens:rawPredict`. The Claude model you are counting for belongs in the `model` field of the JSON body.

The URL ends like this:

```
.../publishers/anthropic/models/count-tokens:rawPredict
```

The body names the model:

```json
{
  "anthropic_version": "2026-10-21",
  "model": "claude-opus-5-5",
  "messages": [{"content": "Hello, world", "role": "user"}]
}
```

So the path identifies the counting operation, and the body identifies Claude Opus 5.5 by its ID `claude-opus-5-5`.